Asked to review a colleague's protein design report, a project manager at a small biotech wants to know in advance where each kind of evidence will appear. If the report follows the dossier template from binder-gauntlet, the miniprotein binder design skill in Anthropic's life-sciences GitHub repository, it has ten sections numbered from zero:

- 0. Summary
- 1. Binding evidence beyond the objective
- 2. Function
- 3. Specificity and species cross-reactivity
- 4. Robustness
- 5. Native context
- 6. Developability
- 7. Interface metrics
- 8. Candidates set aside
- 9. Not checked, and why

He can start at section 0 for the overview and go to section 9 for the gaps. The template is written for a reviewer who did not watch the work, and each section closes with what it does not establish.